The **Tools** tab of the Inspector, the side panel in the Claude Console's session viewer, shows each tool's failures for a Claude Managed Agents (beta) session. It is worth opening during debugging, because a failed tool is often the explanation for unexpected agent behavior. Alongside the tool results, go through the session's events: errors are reported there as `session.error` events. The viewer is accessible only to Developers and Admins.